Scores near zero greet the developer testing a ticket sorter for a music streaming service. The script demands that both Claude's category and its one-sentence recap match what a human agent once typed, and two recaps of the same email rarely share their wording.

Anthropic's Python ticket routing evaluation, built on Claude Haiku 5.5 (`claude-haiku-5-5`), grades only the intent, which is the category label such as `Refund/Exchange`. The test case supplies the right answer as `actual_intent`, and `intent` is the value extracted from Claude's `<intent>` tags:

```python
correct = actual_intent.strip() == intent.strip()

return summary, intent, correct, usage
```

Both strings lose their leading and trailing whitespace, and the prediction is correct when what remains is equal. The summary is returned alongside the result, but it plays no part in computing `correct`. Dropping the recap comparison leaves the developer with an accuracy figure for the label alone.